**Cost comparison: three ways code can reach Claude in an Agent Skill**

Whatever an Agent Skill loads shares Claude's context window with the system prompt, the conversation history and the user's request. When a Skill on Claude Platform needs some logic, such as extracting fields from a PDF form, the author has three routes.

| Route | Instruction | Code in context? |
|---|---|---|
| Generate | No script is bundled and Claude writes one | Yes |
| Read | "See `analyze_form.py` for the field extraction algorithm" | Yes |
| Run | "Run `analyze_form.py` to extract fields" | Not required |

*Generating* is possible, but Claude's ability to write a script is no argument for omitting one. Against generated code, a bundled utility saves tokens, saves generation time, is more reliable and keeps results consistent across uses.

*Reading* has a narrower purpose. It suits complex logic that Claude should consult as reference. Because the same file can be either read or run, the instructions have to make the intent plain, and the opening verb does that work in the two phrases above.

*Running* is the most common treatment. An instruction file such as `forms.md` mentions the script, and Claude executes it without loading its contents. For most utility scripts this is the preferred route on grounds of reliability and efficiency.

The table describes what the author intends, and real sessions show what happens. Watch which files Claude opens, in what sequence and how often, then revise from that evidence instead of from assumptions. An unanticipated reading order might mean the layout is less intuitive than it seemed. A file that Claude returns to repeatedly is a candidate for the main `SKILL.md`.